A stale install of the Anthropic Python SDK is the first suspect when expected features are absent after an upgrade. Even though you upgraded the `anthropic` package to its latest version, the Python environment is likely still using an older one. Checking the version at runtime shows whether that is the case:

```python
import anthropic

print(anthropic.__version__)
```